**Preparing a ConfigMap or Secret for a runner update**

Hook scripts delivered through a Kubernetes mount need `defaultMode: 0755`, and any step that copies or links that config into sessions should limit itself to files that aren't already there. Ahead of the update, go over the `env`, hooks, rules and settings held in the mounted config. These tasks followed from Claude Code 2.1.339, released December 7, 2026, which changed, in a breaking way, how the self-hosted runner reads config mounted read-only from a Kubernetes ConfigMap or Secret.